**How tres-import-contacts talks to TRES**

tres-import-contacts, the contact-import skill in the TRES Finance plugin for Claude Code, sends every GraphQL call through one MCP server, `user-tres-finance`, using that server's `execute` tool. Its workflow opens with an authentication step: Claude calls `get_viewer` with no arguments. That call confirms the session is active and lets Claude note the name of the organization before the file is read.